**Q: We have our own internal tool, and all I want is a link that starts a Zoom Phone call or opens a text message. I think a URI scheme handles that. Correct?**

Correct. The `build-zoom-phone-integration` skill, part of the partner-built Zoom plugin in Anthropic's knowledge-work-plugins repository, says that click-to-dial or SMS launch from an external UI is done with URI schemes, and it names two of them:

```
zoomphonecall://
zoomphonesms://
```

This is one branch of the skill's routing guardrail, the short set of rules that matches a user's need to a Zoom Phone surface. The same guardrail sends embedded softphone behavior in a web app to Smart Embed, and sends call records, analytics or automation to the Phone REST API and webhooks.